**If I use Anthropic's sample performance review command in Claude Code, what format does it ask the findings to come back in? And what if my code is already fine?**

The example performance-optimization.md in Anthropic's November 25, 2025 CLAUDE.md guide asks for seven parts per issue. They are Issue; Location (file, function, line numbers); Impact, with severity rated Critical/High/Medium/Low and the expected performance degradation explained; Current Complexity (time/space, where applicable); Recommendation; Code Example, showing an optimized version when possible; and Expected Improvement, quantified if measurable.

Well-optimized code has its own instructions. In that case the command tells Claude to confirm the optimization status, list the performance best practices that are properly implemented, and note any minor improvements possible.